The Zoho Analytics MCP Server is in Beta and implements the Model Context Protocol, abbreviated MCP. The Claude marketplace listing for the Zoho Analytics plugin describes MCP as a standardized interface that enables AI models to interact with applications. The listing attaches the Beta label to the server's name, writing it as "Zoho Analytics MCP Server (Beta)".